For a recruiting firm's agent that posts openings on job boards, a developer plans a comparison: the same form-filling task, run on as many Claude models as possible. She wants a platform that won't shorten her list.

The task uses the browser and computer use SDK toolsets, a beta feature of the Python and TypeScript SDKs that lets Claude operate a browser or desktop through the Messages API. The widest support is 14 models, and four offerings share it: the Claude API, Claude Models on Google Cloud (Anthropic managed), Claude Models on Google Cloud (Google managed), and Microsoft Foundry (hosted on Anthropic).

On any of the four, her comparison can cover:

- Claude Opus 5.6, 5.5, 5 and 4.8
- Claude Sonnet 5.6, 5.5 and 5
- Claude Haiku 5.5
- Claude Fable 5.2, 5.1 and 5
- Claude Mythos 5.2, 5.1 and 5